Errors, Rate Limits and API versions are three operational references for the Claude API, all located under `https://platform.claude.com/docs/en/api/`:

- `https://platform.claude.com/docs/en/api/errors.md` lists HTTP error codes, what they mean and retry guidance.
- `https://platform.claude.com/docs/en/api/rate-limits.md` gives the current rate limits by tier and model.
- `https://platform.claude.com/docs/en/api/versioning.md` supplies the migration guide URL for each version of the API.